**Can a score from an unsplit eval be published?**

A score obtained with no cases held out from the analysis can guide the next change to a Claude-powered app, but it should not be published. Gains are still meaningful when they persist over repeated runs of the same prompts. What is missing is a test set kept away from the analyzer, the role that reads transcripts to propose fixes. To make this limit visible, the hill-climbing report marks each round's score as directional.